**An upgrade that raised cost per solved task**

Most model upgrades in Anthropic's coding tests cost less per solved task, but not all of them did, which is a reason to test an upgrade on your own tasks before switching on the Claude Platform. One step raised cost per solved task by 21% while adding 12 points to the share of tasks solved. It was the move from Claude Opus 4.8 (one run) to Claude Opus 5, both at shipped defaults, counted over 478 SWE-bench Pro problems and priced as a customer is billed.